A freelance web developer leaves Claude Code's quicker setting on all day. After updating, she opened a new session in VS Code expecting the latest Opus and found Opus 5.5 still in use. Restarting the editor changed nothing.

Her fast mode setting was the reason. Claude Code 2.1.354 (December 21, 2026) changed new sessions with fast mode on, in both the terminal and VS Code, to stay on Opus 5.5 where Opus 5.6 can't run fast. The rule covers only that case: fast mode is on, the session is new, and Opus 5.6 has no fast option where she runs it.

No reinstall is needed. If she wants the newer model anyway, she opens the model menu and picks Opus 5.6, which switches the session over. Otherwise she can leave things alone and continue on Opus 5.5.